**I thought app-triggered summaries were an Opus-only thing. We run Claude Haiku 5.5 on the Claude API, so are we out of luck?**

Claude Haiku 5.5 is supported. On-demand compaction, where you send the `compaction` parameter and get a summary back, is in beta on select models through the Messages API, using the `compact-2026-09-04` header. The Claude API list spans five families:

- Claude Haiku 5.5
- Claude Sonnet 4.6, 5, 5.5 and 5.6
- Claude Opus 4.6, 4.7, 4.8, 5, 5.5 and 5.6
- Claude Fable 5, 5.1 and 5.2
- Claude Mythos 5, 5.1, 5.2 and Claude Mythos Preview

These are the models for the Claude API itself. Cloud platforms have their own lists, which can be shorter.